**Q: Our desktop automation agent declares `computer_20251124` and runs fine on Claude Fable 5.1. Can I just change the model ID to `claude-fable-5-2`?**

Not on most platforms. Claude Fable 5.1 takes computer use in two forms: the `computer_toolset_20260801` toolset, and the earlier `computer_20251124` tool when you send the `computer-use-2025-11-24` beta header. Claude Fable 5.2 and Claude Mythos 5.2 support computer use through the toolset. If a request to either model declares a `computer_20251124` tool, it fails with a 400 `invalid_request_error` everywhere except Amazon Bedrock. Migrate the integration to `computer_toolset_20260801`. Because Claude Fable 5.1 already accepts that toolset, you can make the tool change before you change the model.